**Model requests started failing right after a workspace change**

*Chasing a mystery: yesterday someone tightened our workspace settings, and today an async tools session emits `model_request_failed_error`. Nothing in the message mentions settings. Related?*

It may be. Check whether the workspace still allows the session's inference geography. In a Claude Managed Agents (beta) session with async tools, a disallowed geography is one cause of `model_request_failed_error`, and the error's message doesn't name the geography, so searching the text won't confirm it.

If that's what changed, allow the geography again and then send a message to the session. If the geography is still allowed, look at other causes: other failed model requests share this type, and the Messages API may be refusing async tools for the thread's model or your organization.